A government contractor does not have to be an agency to use Anthropic's FedRAMP High authorized product, because organizations that support government work are among those it is offered to. The other eligible groups are U.S. federal agencies, state agencies, local agencies, and qualifying public sector organizations. The product that serves all of them is Claude for Government, which runs in the Claude Desktop app.